**The `github` server value in `managedMcpServers`**

`"server": "github"` turns on the GitHub connector that is bundled with Claude Desktop on 3P (third-party). The value goes in an entry of `managedMcpServers`, the managed-configuration key for MCP servers. The `server` field is set instead of a transport, and each built-in server has its own fields. In the app's configuration window, this entry type appears as **GitHub**.

```json
{ "name": "github", "server": "github" }
```